Eleven method names make up the core of the Zoom Probe SDK as recorded by the Zoom plugin for Claude, a partner-built plugin in anthropics/knowledge-work-plugins. Two begin with "request": `requestMediaDevicePermission` and `requestMediaDevices`. Five contain "diagnose": `diagnoseAudio`, `diagnoseVideo`, `startToDiagnose`, `stopToDiagnose` and `stopToDiagnoseVideo`. Two begin with "report": `reportBasicInfo` and `reportFeatures`. The remaining pair is `releaseMediaStream` and `cleanup`. Drawn from the global and class reference surfaces, the list appears under "Core Methods" in the plugin's Probe SDK reference map.